**We subscribed to all four `environment.*` webhook types in Managed Agents, so I assumed we'd hear about our self-hosted work items too. Nothing has come in. Is our endpoint misconfigured?**

Silence about work items is expected and doesn't point to a configuration problem. The self-hosted work items of a Managed Agents environment emit no webhook events, so no subscription will ever deliver them. The four types you picked describe the environment resource itself: `environment.created`, `environment.updated` (sent only when at least one field changed), `environment.archived` (not sent again when an already-archived environment is re-archived) and `environment.deleted`. Keep those subscriptions for environment lifecycle changes, and don't design anything that waits for a webhook about a work item.